**Controlling who can see an environment**

An environment in the Claude API can be visible to all accounts or hidden from every account except the one that owns it. Restricting it to the owner takes the value `"account"`, while opening it to all accounts takes `"organization"`. This body limits an existing environment to its owning account:

```json
{"scope": "account"}
```

The setting is called `scope`, and it can be changed with the beta Update Environment method.